Which levers does a developer have when a current Claude model (such as Claude 4.6 and later models or Claude Haiku 4.5) returns text in the wrong shape? You can rephrase a prohibition as a description of the desired result. You can name an XML tag for Claude to write inside, known as an XML format indicator. You can restyle the prompt itself so that it resembles the intended output. Finally, you can spell out specific preferences in a detailed prompt. These are the four particularly effective techniques for controlling the format of responses.